**Can a move to a newer model repair a changed history?**

No. Take a harness that alters an early message while on Claude Haiku 5.5 and then routes the conversation to Claude Opus 5.5, which reads Haiku 5.5 reasoning. Being readable does not excuse those blocks from verification: Opus 5.5 tests whether everything ahead of each block is still as it was, and the alteration fails that test. In preserved thinking on the Claude API, this test is the prefix check, and a model that reads another model's `thinking` block applies it to that block too.